**What is `ant apply` for?**

*A coworker mentioned it when I showed her my Rust code that creates our Claude Managed Agents agent. My code works, so why would I switch?*

`ant apply` takes files that define your agents and environments and syncs them to the platform. You keep those files under version control, and this is the recommended way to manage both kinds of resource in Managed Agents (beta), ahead of creating them from application code.

Agents persist and are meant to be created once and referenced by ID, so their definitions fit well in tracked files. Your Rust application then only refers to the agent and environment by ID. Creating them through the SDK remains possible when you must, provided it happens during setup and you store the IDs.